One column per round, with a mean score on the primary metric for each case: that is the per-case history kept while a Claude-powered app is repeatedly changed and rescored on a fixed eval (hill-climbing). Nobody fills the table in by hand, since it is derived whenever the full or the lite report builder does its work. In the default layout it is found at `.claude/hillclimb/<flow>/trajectory/scores.tsv`.